`ui/notifications/initialized` is the notification that `app.connect()` in the MCP Apps SDK sends. To replace a view that is open full screen in Claude, a new MCP App view (a rendered instance of the app's UI that supports `fullscreen`) must send it within 15 seconds of when Claude starts to load the view. Those 15 seconds include reading the `ui://` resource and loading the view. A view that starts later appears in the conversation, behind the full-screen view. In TypeScript:

```ts
import { App } from "@modelcontextprotocol/ext-apps";

const app = new App(
  { name: "example-app", version: "1.0.0" },
  { availableDisplayModes: ["inline", "fullscreen"] }
);
await app.connect(); // sends ui/notifications/initialized
```